Judging refolded binder candidates involves three kinds of measurement. Interface scores come from ipSAE (Dunbrack, 2025), computed on the aligned-error output of each prediction, alongside the ipTM and interface pLDDT values that predictors report in their confidence files. Whether a refold matches the design model, known as pose agreement, is checked by DockQ or an interface RMSD. Comparing every binder with every other using TM-align or US-align yields structural clusters. All three run on the CPU as step 4 of binder-gauntlet in anthropics/life-sciences.